**`telemetry_destinations.test` (Anthropic Python SDK, beta)**

`client.beta.organization.telemetry_destinations.test(destination_id)` tests one of an organization's telemetry destinations. It is a beta method of the Anthropic Python SDK whose only argument is the destination's ID. The HTTP call behind it is POST /v1/organizations/telemetry_destinations/{destination_id}/test, and the value it returns is a `BetaTelemetryDestinationTestResponse`. In this snippet `client` is the SDK client and `destination_id` identifies the destination.

```python
result = client.beta.organization.telemetry_destinations.test(destination_id)
# BetaTelemetryDestinationTestResponse
```